The `claude_code_user_plugins_updated` activity type (object `ClaudeCodeUserPluginsUpdated`) belongs to Anthropic's Compliance API feed at `GET /v1/compliance/activities`. It records an update, on Anthropic servers, to a user's Claude Code plugin selections, meaning which plugins are installed and which are enabled. `keys_written_count` covers selections that were added as well as selections whose enabled state changed. `keys_deleted_count` covers selections that were removed. `deleted_all` is true when one request removed all of the user's plugin selections.